**Stopping a Claude Code turn with an explanation**

A Claude Code hook that detects a broken build can halt the current turn and tell the user what went wrong. It exits 0 and prints this JSON to stdout:

```json
{ "continue": false, "stopReason": "Build failed, fix errors before continuing" }
```

Here `"continue": false` ends the turn. The explanatory text is displayed to the user and remains part of the conversation, where Claude can read it should the conversation go on. The field carrying that text is `stopReason`.